List Connector Request Requesters, the Claude API endpoint that lists members who asked for a directory connector, is paginated with two query parameters. `limit` sets the page size, with a default of 20, a minimum of 1 and a maximum of 100. `page` takes an opaque cursor copied from the previous response's `next_page` field, which is a string or null. The endpoint sits in the Connectors API, in beta for Claude Enterprise organizations only and closed to those with HIPAA readiness enabled.